**The `/archive` suffix on vault and credential paths**

`/archive` is the path suffix that archives a resource in the vault API of Claude Managed Agents (beta). It is appended to the resource's own path, and the request method is `POST`. After a vault's path it archives the vault, the container of credentials. After a credential's path it archives that individual secret.

```
POST /v1/vaults/{vault_id}/archive                               ArchiveVault
POST /v1/vaults/{vault_id}/credentials/{credential_id}/archive   ArchiveCredential
```